The inference credential on your server deserves a look early in any plan to enable risk detection, the agent review feature of self-hosted Claude Managed Agents. Checks send recent session content to your inference provider, and the setup requirements name one model that the credential has to be able to call there. That model is Claude Haiku 5.5, identified as `claude-haiku-5-5`. Confirm access to it before clicking **Turn on risk detection** in the console.